**Reference: credentials and sign-in in Claude Desktop 3P deployments, August 2026**

Two releases changed how third-party (3P) deployments of Claude Desktop sign users in and authenticate to plugin marketplaces. Each change came with a condition that the administrator's infrastructure had to meet.

| Change | Version | Condition |
|---|---|---|
| Gateway device-code sign-in refreshed silently | v1.34493.0 (2026-08-20) | The gateway also issues a refresh token |
| Sign-in showed the account's email | v1.37937.0 (2026-08-25) | The gateway returns an email |
| A marketplace reused the bootstrap sign-in | v1.37937.0 | A `url` marketplace on the bootstrap server's own origin |
| More credential helper outputs were accepted | v1.37937.0 | The helper returns a username or `authtype=Bearer` |

Silent refresh replaced a prompt to sign in again at every access-token expiry. The email replaced the computer's login name as the displayed identity.

The bootstrap server is the one from which the app fetches its configuration. In `allowedPluginMarketplaces`, a beta key at the time, a qualifying entry could set `credentialKind: "inferenceCredential"`, and the app fetched that marketplace with the same sign-in that it used for the bootstrap configuration. The option was described only for marketplaces on that origin.

Credential helper support served other hosts. With a username or `authtype=Bearer` in the helper's output, marketplaces on Bitbucket Data Center or behind GitLab deploy tokens were able to authenticate.